A graduate student with a small lab account wants to leave an agent working overnight, but he needs a hard limit so that one run cannot spend more than five dollars.

Claude Managed Agents has an enforced spend ceiling on a single session, taught in `CMA_cap_session_spend.ipynb` in the anthropics/claude-cookbooks repository. The cap is set with the `budget` field on `sessions.create`. Its amount is in cents, so his five-dollar limit is written "500".

The notebook covers how to follow spending through the `session.usage` snapshot events and `usage.list_cost`, and it covers the `budget_reached` pause. The cap is not fixed at creation: the notebook shows raising, lowering and removing it with `sessions.update`, which is the call he would use in the morning if the work deserves more money.